**A test target that doubles as sample code for MCP server developers**

Developers building servers with a Model Context Protocol (MCP) SDK were meant to find an example inside that SDK's repository. The example was not separate sample code: it was the same server that simplified conformance tests would run against, checked into each SDK's repo so that server implementers could learn from it. This dual-purpose component was the Everything server, and the plan to store one per SDK repository came from SEP-1730 (SDKs Tiering System, created 2025-10-29).